**What to save, and when, so a restart repeats nothing**

Suppose a client process places an order through a custom tool, crashes, and comes back to find that call listed again. It can skip the second order only if it saved two things durably: the call's event ID before the tool began, and the result before it was sent. A repeat listing needs no crash, either. In Claude Managed Agents sessions with async tools, multiple idle events can name one call, even a call that is already under way.